A trade association's software contractor is preparing a Windows app for an annual conference on Zoom. The organizers want large presentations, small group sessions, audience questions, votes, a shared drawing surface and a public broadcast.

In the Zoom Windows Meeting SDK, each of these has its own controller, an object obtained from the meeting service (`IMeetingService`) that operates the feature. The Zoom plugin's architecture guide, in Anthropic's knowledge-work-plugins repository, shows the pairs for webinars, breakout rooms, Q&A, polls and surveys, the whiteboard and live streaming:

```cpp
IMeetingWebinarController* webinarCtrl = meetingService->GetMeetingWebinarController();
IMeetingBOController* boCtrl = meetingService->GetMeetingBOController();
IMeetingQAController* qaCtrl = meetingService->GetMeetingQAController();
IMeetingPollingController* pollingCtrl = meetingService->GetMeetingPollingController();
IMeetingWhiteboardController* whiteboardCtrl = meetingService->GetMeetingWhiteboardController();
IMeetingLiveStreamController* liveStreamCtrl = meetingService->GetMeetingLiveStreamController();
```

Two names are abbreviated and easy to miss when she searches the `.h` header files: breakout rooms appear as `BO`, and Q&A appears as `QA`.